**Avoiding a privileged socket on the service that publishes SPIRE's keys**

SPIRE Server's API socket is privileged. In a Claude API federation setup, the SPIRE OIDC Discovery Provider is connected to that socket whenever it is configured with `server_api`. An operator who does not want the provider to hold such access can have it obtain the bundle from a SPIRE Agent's Workload API. The same route works when the provider sits on a node with no path to the Server. The configuration for it is a `workload_api` block containing `socket_path` and `trust_domain`.